An engineer in an alignment group wants to train a Claude model further on a dataset the group built, then compare its behavior before and after. He plans to pay for the training with free research credits from Anthropic.

The plan doesn't work under the External Researcher Access Program, which grants free API credits for high-priority AI safety and alignment research. The program's FAQ says that Anthropic does not currently provide finetuning access via an API. Finetuning, the further training he has in mind, is available for Claude models in preview mode via AWS Bedrock, and the program does not cover it.

He can still apply for credits for the parts of the study that call Anthropic's standard models through the API. The finetuning step has to be arranged and funded outside the program.